Repositories, domains, and buckets that a developer adds to their own auto mode `environment` list in Claude Code count as trusted for the data exfiltration rule, even on a computer running the example HIPAA managed settings. Those developer entries are still merged in. What the organization's file does preserve in that list is the set of built-in sensitivity entries, and it does so by pinning `"$defaults"` in `environment` within `settings-hipaa.json`, the example file in the anthropics/claude-code repository.